**Store, memory, version: the three layers of Managed Agents memory**

Persistent memory in Claude Managed Agents, a beta feature, is easiest to understand as three nested ideas, each with its own job.

The outer layer is the **memory store**. It is a set of text documents optimized for Claude, and it is scoped to a workspace. Attaching a store to a session mounts it as a directory in that session's sandbox. From the agent's side, memory is then ordinary files, read and written with the file tools that serve the rest of the filesystem. Those interactions depend on the agent toolset, so the toolset has to be enabled when the agent is created. The agent also learns where the directory is: the platform automatically adds a note about each mount to the system prompt. Two deployments vary from this picture. A self-hosted sandbox holds a synced, downloaded copy instead of a live mount, and on Amazon Bedrock the agent uses service-run memory tools instead of a directory.

The middle layer is the **memory**, a single document identified by its path, such as `/formatting_standards.md`. Memories are not reserved for the agent. A developer can read and edit them directly, either through the API or in the Claude Console. That access supports tuning what the agent knows, importing existing material, and exporting what has accumulated.

The inner layer is the **memory version**. Any change to a memory produces one, and versions are immutable. Taken together they form an audit trail of everything the agent writes, and they permit point-in-time recovery. If an agent replaces a useful project convention with a poor one, the earlier state of that memory is still on record as a version.